**Q: I've done a bunch of practice essays with Anthropic's claude-for-legal law-student plugin and want to reread the comments. Also, does anything keep track of patterns from one session to the next?**

The feedback is saved under the `law-student/` folder in your working directory, in one place for IRAC essay sessions and another for writing feedback:

```
irac-sessions/[student]/[date]-[topic].md
writing-feedback/[student]/[date]-[assignment].md
```

Those files hold the feedback from individual sessions. IRAC files are named by date and topic, and writing files are named by date and assignment. For patterns over time, open `tracker.md`. Each of the two student folders, `irac-sessions/[student]/` and `writing-feedback/[student]/`, holds its own `tracker.md` for cross-session pattern tracking.